**Annotated reading: the `sts:GetWebIdentityToken` statement for Claude Platform on AWS**

When a principal calls Claude Platform on AWS, the service's gateway calls AWS STS as that principal, obtains a JWT (a web identity token), and forwards it to Anthropic. The IAM statement below permits that step under two conditions.

```json
{
  "Effect": "Allow",
  "Action": "sts:GetWebIdentityToken",
  "Resource": "*",
  "Condition": {
    "ForAnyValue:StringEquals": {
      "sts:IdentityTokenAudience": [
        "https://api.anthropic.com",
        "https://platform.claude.com"
      ]
    },
    "StringEquals": {
      "aws:CalledViaLast": "aws-external-anthropic.amazonaws.com"
    }
  }
}
```

**The audience condition.** `sts:IdentityTokenAudience` requires the call to name one of Anthropic's two audiences, `https://api.anthropic.com` or `https://platform.claude.com`.

**The caller condition.** `aws:CalledViaLast` requires the gateway, `aws-external-anthropic.amazonaws.com`, to be the one making the call.

**Where the same limits already apply.** Three AWS managed policies restrict the action in this way: `AnthropicLimitedAccess`, `AnthropicReadOnlyAccess`, and `AnthropicFullAccess`. Each one also carries the companion action, `sts:TagGetWebIdentityToken`, so a principal with any of the three attached needs no further STS grant. That holds whether it signs requests with SigV4 or presents an API key.

**When you write the statement yourself.** AWS's managed policies are built for common access patterns. For finer control, a custom policy in ordinary IAM syntax allows or denies individual `aws-external-anthropic` actions, such as `aws-external-anthropic:CreateInference`, on particular workspaces. The author of that policy is responsible for both STS actions. The statement above supplies only one, so `sts:TagGetWebIdentityToken` needs its own Allow with `"Resource": "*"`. Leaving out either action produces a 403 `permission_error` that names the denied action, even when every `aws-external-anthropic` action is granted.